**How do I get a Zoom access token with Server-to-Server OAuth?**

Send a POST to `https://zoom.us/oauth/token`. The `Authorization` header is `Basic` followed by the base64 encoding of `CLIENT_ID:CLIENT_SECRET`, the `Content-Type` header is `application/x-www-form-urlencoded`, and the body is `grant_type=account_credentials&account_id=ACCOUNT_ID`. The `build-zoom-rest-api-app` skill in the Zoom plugin of Anthropic's knowledge-work-plugins repository shows the request with curl, where the uppercase names are placeholders for your own values:

```bash
curl -X POST "https://zoom.us/oauth/token" \
  -H "Authorization: Basic $(echo -n 'CLIENT_ID:CLIENT_SECRET' | base64)" \
  -H "Content-Type: application/x-www-form-urlencoded" \
  -d "grant_type=account_credentials&account_id=ACCOUNT_ID"
```